**Design note: what to settle alongside the rules of a Claude latency search**

A measured latency search tests many changes to a Claude workload on an eval and ends with a final re-run, whose numbers are the ones reported. Several design choices are settled up front, together with the decision rules.

**The comparison test.** One rule states what counts as a difference in seconds by naming the test used to compare two versions. It also covers the quick first pass over configurations (combinations of model, effort and thinking), specifying which subset of tasks that pass uses and how far under the quality bar a configuration must fall to be dropped. An example margin is the quality noise, meaning the quality gap between two runs of the current setup, with a few points added.

**Held-back tasks.** Reserving tasks for the final re-run splits the eval in two. The split is made only if each part still has enough tasks for the percentile being measured. An eval too small for that gets a fresh pass over the original tasks as its final re-run, and the report discloses it.

**Concurrency.** Total concurrency is one fixed value from the first pass to the last. Two levers call for a different method: concurrency itself and items per request. For those, the measurement is the time for the entire job at production's concurrency.

**The reference point.** The baseline normally means the current setup. If that setup misses the quality bar, the search first looks for a configuration that clears it and uses that as the baseline from that point onward.